Keeping a task list in Claude Code involves four operations, each with its own tool. To add a task, Claude calls `TaskCreate`. To inspect a single task, it calls `TaskGet`, and to see all tasks and their statuses, it calls `TaskList`. Deleting a task or editing its status, details, or dependencies is done with `TaskUpdate`. Availability depends on the model: some models have the set by default, while the rest require an opt-in.